**When a trusted proxy forwards a non-IP client value**

A proxy listed in `listen.trusted_proxies` can send the Claude apps gateway an `X-Forwarded-For` entry that is something other than an IP address, which leaves the gateway unable to identify the actual client. It warns about this once in its log and names what to check. The outcome depends on the `access_control` lists in `gateway.yaml`. If neither covers the request, the gateway answers it and treats the proxy's address as the client IP in audit records and per-IP rate limits. If either covers it, the response is `403`, audited with the reason `xff_unparseable`.